**A skeptic pass can be stricter than expected**

The adversarial skeptic pass in a Claude Code dynamic workflow, where agents try to refute confirmed verdicts, may flag claims that the documents largely support. Outcomes can differ from run to run. In the Claude Cookbook investor-update example, claims 3, 9 and 10 tend to draw challenges: no prior baseline backs "grew", the launches are not confirmed within Q2, and a six-hour outage is called "brief". The example counts this as the check doing its job, since an over-strict flag costs a minute of human review and an under-strict pass costs credibility with investors.